**Reading every thread of a Managed Agents session across pages**

To collect all of a session's threads on the Claude API's Managed Agents beta, a client calls List Session Threads (`GET /v1/sessions/{session_id}/threads`) and checks the cursor that comes back. When it is null, the listing is complete. When it is a string, the client sends it with the following request to continue. Movement goes forward only, and the cursor is opaque. The response carries it as `next_page`, and the request passes it back in the optional `page` query parameter.